**Why can't I use the prebuilt skills on my own Managed Agents server?**

*I'm following the hosted Skills guide and its examples use prebuilt skills. I figured those ship with the self-hosted server too, since the API is the same. Don't they?*

They don't. A self-hosted Claude Managed Agents server has the same API as the hosted service, but the prebuilt skills used in that guide's examples aren't available on it. To give an agent skills there, upload custom skills.

Pay attention to layout when you package one. All of a skill's files belong in a single top-level folder, like this:

```text
my-skill/SKILL.md
```

Any other files for that skill go inside `my-skill/` as well.